Prompting for an advisor call replaces `tool_choice` where forcing is unavailable on the Claude API's beta advisor tool, either because the executor model rejects forced tool use or because the request uses manual extended thinking. The technique depends on the executor. Opus executors take Opus-specific prompting for increasing advisor calls. Other executors take the mid-conversation nudge, a short reminder sent as another user message when the advisor has not yet been called. Neither method guarantees a call, so measure how often the executor consults the advisor model.